**How to claim the Claude API credits in your Max, Ultra, or Team plan**

Claiming connects your Claude subscription to a Claude Console organization, which then receives the credits.

1. **Confirm your roles.** You need one role on each side. On the Claude plan, you must be the subscriber (Max or Ultra) or a Primary Owner or Owner (Team). In the Console organization, you must hold Admin or Billing. If you have no Console organization yet, create one at platform.claude.com beforehand, or create it while claiming.
2. **Open billing settings on claude.ai.** Max and Ultra subscribers go to **Settings > Billing**. Team plans use **Organization settings > Billing**.
3. **Choose the organization carefully.** In the **API credits** section, select the Console organization that should get the credits. A plan links to exactly one organization, and an organization accepts credits from one plan. You can't switch the link yourself afterward, and a change means contacting support. Pick the organization where you intend to build.
4. **Link it.** Linking is also how you accept the program terms.
5. **Check the result.** Open the Console Billing page at `platform.claude.com/spending/billing` and find **Promotional credits**, which lists the amount and the expiry date. Make your first request from the linked organization.

If the **API credits** section is missing from your settings, your subscription may not be eligible, because ineligible subscribers aren't shown it. Contact support if you believe you qualify.